**What does an agent file look like for `ant apply`?**

*I'm moving a Claude Managed Agents agent into my repo. Where do the settings go, and where does the system prompt go?*

Both go in one Markdown file, such as `agents/summarizer.md`. The YAML frontmatter (the block between the `---` lines) is the agent config, with fields like `name`, `model` and `tools`. The Markdown body below it is the system prompt.

```markdown
---
name: Summarizer
model: claude-sonnet-5-6
tools:
  - type: agent_toolset_20260401
    default_config: {permission_policy: {type: auto}}
    configs:
      - {name: web_fetch, enabled: false}
      - {name: web_search, enabled: false}
---

You are a helpful assistant that writes concise summaries.
```

This example turns off both web tools. Sync it with `ant apply agents/summarizer.md`, using Anthropic's `ant` CLI 2.18.0 or later.